**How to start a demo from anthropics/commerce-agents**

The example verticals in Anthropic's commerce-agents repository each run a shopping agent and a merchant agent built on Claude. These steps bring one of them up.

1. **Provide chat credentials.** The demos read `ANTHROPIC_API_KEY` or `ANTHROPIC_AUTH_TOKEN`. When a value exists in more than one place, the environment takes priority over `<vertical>/.env`, and that file takes priority over the `.env` at the repository root. With neither variable set, the client credential chain is used. To force that chain even when keys are present, set `COMMERCE_DEMO_AUTH=sdk`, which skips the `.env` files and clears the key variables. Running `run_demo.py` with `--federated` sets it for you.

2. **Launch a vertical.** The command takes the vertical's name:

   ```bash
   python scripts/run_demo.py travel
   ```

   The README inside that vertical gives its ports, prompts to try on both surfaces, and what the vertical adds to the libraries.

3. **Let the script connect the web apps.** A web app sends its requests to the address in `NEXT_PUBLIC_API_URL`, whose default is `http://localhost:<API_PORT>`. The script sets this variable to the port on which the API came up. Timing matters if you change a setting yourself: the API reads its variables at startup, whereas a web app takes its `NEXT_PUBLIC_` values when it is built or when its dev server starts.

4. **Note the showcase address.** Once the demo is up, `run_demo.py` prints the URL of the storefront's showcase page. Every web app serves `/showcase`, which renders each of that app's components from `lib/showcase-fixtures.ts`. The page works without the API and without a key, and the examples README advises opening it when changing a component.